Pratham, the education nonprofit founded in India, uses methods that have been formally tested. The Claude customer case study on Pratham states that more than 10 randomized controlled trials have validated these methods, and that the trials include studies by MIT's J-PAL. The same case study reports that the World Bank has recognized the Pratham method as one of the best investments in education.